**Q: I started a Claude Code session in the terminal on my desktop and want to continue on my laptop. I copied the session ID over, but `claude --resume` says there's no such conversation. Same account, so shouldn't it work?**

The ID alone isn't enough, because Claude Code stores session transcripts locally. The transcript for that session is on your desktop, and `claude --resume <session-id>` looks only among the projects on the machine where you run it. On the laptop no saved transcript matches, so you get:

```text
No conversation found with session ID: <session-id>
```

Claude Code exits with code 1 after that message. Resume the session on the machine where it ran, which in your case is the desktop.